**The extra sentence after `No such tool available` in Claude Code**

`No such tool available` is the error Claude Code returns when Claude calls a tool name missing from the session's tool list. The error sometimes carries a second sentence after the tool name. Claude Code adds it when it can tell why the tool is missing, and the sentence either gives the reason or names the tool to call instead:

```text
Error: No such tool available: read. Tool names are case-sensitive: call Read instead.
```